**Carry on or stop: four data problems compared**

Anthropic's Claude for Financial Advisors plugin contains a skill, portfolio-rebalance-review, whose usual response to missing data is to continue with the best pass available. Some problems halt the work instead.

| Situation | What the skill tells Claude to do | Does the review continue? |
|---|---|---|
| No portfolio system is connected | Say where the call would have been made, offer to search the firm's document store for an export or statement, then ask for a CSV/PDF export, custodian statement or paste. | Yes, with gaps marked "— pending [connector]". |
| A portfolio system is connected, but none that is connected returns structured holdings | Ask in one turn for each holding's quantity, market value and cost basis, and each account's registration. | No review is written until they arrive. |
| Addepar's live tool schema documents no tax-lot value for `groupings`, or cost basis is not returned | Say so explicitly and present no fabricated lot data. | The gap feeds the "Completeness" gate. |
| A second system's figures were pulled anyway and disagree with the chosen system on a material fact | Put it to the advisor as a question. | The question is blocking, not a note in the output. |

In the first case, handled by the Connector Placeholder Convention, a missing source degrades only the part of the review that depends on it. The second case is the skill's one exception among missing sources, because drift, wash-sale coordination, the draft plan and the memo all depend on holdings. The Addepar caution exists because cost basis and lot-level fields are not confirmed on every deployment. A material fact in the last row could be a balance or a drift percentage, and the skill also has Claude ask before pulling from any source the advisor raises mid-review.